**When something fails in Checkly, can Claude pull up the explanation of why it broke, or does it only see the raw results?**

It can reach the root cause analyses too. Checkly MCP, Checkly's official MCP server in the Claude marketplace, provides two tools for them: `get-root-cause-analysis` and `get-error-group-root-cause-analyses`. As the names show, the first refers to a single analysis, and the second refers to analyses for an error group. The marketplace listing calls this feature "Rocky root cause analysis" and includes it among the things an agent can inspect, next to checks, test sessions and result assets. It also names root cause analyses as one of the reasons to use the server.